**Recovering after changing the operator service account**

*I switched our Linked billing app to a new operator service account yesterday. Do I now have to chase every single customer to relink?*

Only some of them. The operator is the service account that your back end uses to bill linked customers in the Linked billing beta on the Claude API. To recover from changing it:

1. Make sure that your back end authenticates as the new operator service account. That account must be a member of the app's default workspace, where requests with customers' own access tokens run.
2. Link again each customer whose OAuth tokens you use, following the "Link a customer again" guide.

Customers whom you bill only as the operator service account need nothing more.